**Q: My old Claude Code config binds `messageSelector:select`, and I remember Shift+K and Shift+J jumping through the rewind list. Do I have to rewrite everything?**

You don't have to. Before v2.1.283, the rewind menu's message list ignored `Select` bindings and had five actions of its own: `messageSelector:up`, `messageSelector:down`, `messageSelector:top`, `messageSelector:bottom` and `messageSelector:select`. The list now runs on the Select actions used by generic lists. If your `keybindings.json` binds one of the five old names, that binding keeps working in this list as the Select action that does the same thing.

The default keys did change. Keys such as `Shift+K` and `Shift+J` jumped to the ends of the list by default before v2.1.283, and `Home` and `End` do that now.